Claude's final answer, the one with no tool calls, is normally where an automated tool loop stops. If your loop body edits the messages on every turn, including that one, the Claude SDK tool runner (beta) uses your state and the usual exit can be lost. Wrap each edit in a condition so that turns without tool calls pass through untouched. Add a hard bound too, such as 10, by passing `max_iterations` in Python or TypeScript. The same option is spelled `maxIterations` in C# and PHP, `.maxIterations()` in Java, and `MaxIterations` in Go.